**Finding older files in a long Claude Code on the web session**

*My cloud session has run for a long time and a file from early on isn't in Outputs. Is it gone?*

Try the Show earlier files button before concluding that. Claude Code 2.1.336 (December 3, 2026) improved Outputs in Claude Code on the web with this button, which looks for older files in long sessions. It applies to long cloud sessions and to long Remote Control sessions.

The same release also changed the ordering within Outputs: published artifacts appear above files. If your session has published any artifacts, expect those first, with the files listed beneath them, and use Show earlier files to search for the ones from earlier in the session.